An email-drafting tool checks why Claude stopped writing, so it can warn users about cut-off drafts. After the tool was ported from Text Completions, the older prompt-string interface that `anthropic` Python SDK 1.x removes, to the Messages API, finished drafts started landing in its "unknown reason" branch.

The check reads `stop_reason`, the field that reports why generation ended. Two values survive the move: `"stop_sequence"` and `"max_tokens"` carry over, so those branches can stay. The Messages API adds `"end_turn"` as the value for a normal completion, and the old code had no case for it.

```python
if message.stop_reason in ("end_turn", "stop_sequence"):
    print("Draft finished")
elif message.stop_reason == "max_tokens":
    print("Draft was cut off")
```

Here `message` is the result of `client.messages.create()`, and ordinary finished drafts now match the first branch.